# Code review: a Windows configuration for the MCP Filesystem Server

A teammate on Windows reported that the Filesystem Server, a local Model Context Protocol (MCP) server, fails to load in Claude Desktop with an ENOENT error. The server's logs contain an error that refers to `${APPDATA}` inside a path. This was the submitted `claude_desktop_config.json`:

```json
{
  "mcpServers": {
    "filesystem": {
      "command": "npx",
      "args": [
        "-y",
        "@modelcontextprotocol/server-filesystem@2.4.1",
        "Desktop",
        "Downloads"
      ]
    }
  }
}
```

**Comment 1: relative paths.** `Desktop` and `Downloads` are relative. File paths in this file must be absolute and must be valid, so write them out in full with your real username.

**Comment 2: the `${APPDATA}` error.** When a server on Windows fails to load and its logs mention `${APPDATA}` within a path, the entry may need an `env` key next to `command` and `args` that holds the expanded value of `%APPDATA%`.

The revised file addresses both comments:

```json
{
  "mcpServers": {
    "filesystem": {
      "command": "npx",
      "args": [
        "-y",
        "@modelcontextprotocol/server-filesystem@2.4.1",
        "C:\\Users\\username\\Desktop",
        "C:\\Users\\username\\Downloads"
      ],
      "env": {
        "APPDATA": "C:\\Users\\username\\AppData\\Roaming"
      }
    }
  }
}
```

Save the change and launch Claude Desktop again.

**Comment 3: npm on this machine.** The JSON can be correct while `npx` keeps failing, which may happen when npm has not been installed globally. Look for `%APPDATA%\npm`: it exists on a system where npm is already installed globally. If it is absent, run:

```bash
npm install -g npm
```